Someone who wants to describe a job, leave it with Claude, and return later to check finished output is looking for Claude Cowork. Stepping away does not mean giving up control, because delegated work in Cowork can be steered from anywhere. The person's role sits mainly at the two ends: giving Claude the brief at the start and reviewing the results at the finish.